**`CallError` and `ApiErrorKind` together: the Rust error-handling pattern**

`CallError` and `ApiErrorKind` are both imported from the root of the `anthropic` crate, the Claude API Rust SDK. They combine in one `match` on the result of `create()`. A guard on `CallError::Api` selects rate limits, a `CallError::Timeout` arm catches timeouts, and a final arm converts any other error with `into()` and returns it.

```rust
use anthropic::{ApiErrorKind, CallError};

match client.messages().create(params).await {
    Ok(message) => println!("{}", message.text()),
    Err(CallError::Api(error)) if error.kind() == ApiErrorKind::RateLimit => {
        eprintln!("Rate limited: {error}");
    }
    Err(CallError::Timeout(error)) => eprintln!("Timed out: {error}"),
    Err(error) => return Err(error.into()),
}
```